**Setting up staging for Claude sign-up on our connector. Do I have to publish an app just to try it out?**

Publishing isn't needed. Your test server, the copy of your connector and authorization server that your listing doesn't use, gets its own OAuth app in the Claude Console, and that app can stay unpublished.

To prepare it:

1. Create a separate app with the same client type as your main app. If the main one is a confidential client, this one is too.
2. Configure it the same way, but with the test server's redirect URI.
3. Give the test server the new app's client ID.

Signing in with Claude is prerelease beta software, so endpoints and parameters can change.